**We define every DTO as a Java class. What one change makes Claude answer in the shape of `BugReport`?**

Pass the class to `outputConfig()` on the request builder. That enables JSON outputs, the structured outputs feature that makes Claude's response follow a schema.

```java
static class BugReport {
    public String summary;
    public boolean reproducible;
}

StructuredMessageCreateParams<BugReport> params = MessageCreateParams.builder()
    .model(Model.CLAUDE_OPUS_5_6)
    .maxTokens(1024)
    .addUserMessage("Summarize this bug: the app crashes every time I tap Save.")
    .outputConfig(BugReport.class)
    .build();
```

You still start from `MessageCreateParams.builder()`, but `build()` now yields a `StructuredMessageCreateParams<BugReport>`. The Claude Java SDK derives a JSON schema from `BugReport` and validates that schema locally. When the class contains a constraint that the Claude API does not support, local validation rejects it; the Java SDK does not transform the schema to make it acceptable.